**Q: I use snake_case for everything, so I was going to call my Claude Code plugin `code_review`. Underscores pass validation just like hyphens, right?**

They don't. The manifest reference in Anthropic's plugin-dev plugin lists `code_review` as a bad name and `code-review` as a good one. It gives this validation regex for the `name` field in `plugin.json`, the plugin's manifest:

```javascript
/^[a-z][a-z0-9]*(-[a-z0-9]+)*$/
```

The pattern accepts a lowercase letter, then lowercase letters or digits, with single hyphens between groups. Its valid examples are `api-tester`, `code-review` and `git-workflow-automation`. Its invalid examples are `API Tester` (capitals and a space), `code_review` (an underscore), `-git-workflow` (a leading hyphen) and `test-` (a trailing hyphen).